**Q: I'm reading through Anthropic's cowork-plugin-customizer skill. Am I right that Claude shouldn't add a "None" or "Other" choice to the questions it asks me?**

That's right. The cowork-plugin-customizer skill, which tailors a plugin to an organization's tools and workflows and lives in the knowledge-work-plugins repository, tells Claude not to include `None` or `Other` as options when it uses AskUserQuestion, the tool it uses to put questions to the user. The skill's reason is that AskUserQuestion always includes a Skip button and a free-text input box for custom answers. Someone who has no answer can press Skip, and someone whose answer isn't listed can type it into the box, so both cases are already covered.